**A plant doctor that sees photos but cannot draw**

The maker of a houseplant-care app has two feature ideas: let users photograph a yellowing leaf for advice, and have the assistant return a picture of where to prune. She also wants it to discuss a fertilizer launched in April 2026. The app calls Claude Sonnet 5.

The first idea fits. Claude Sonnet 5 accepts text and images as input. Its output is text, so pruning guidance comes back as written instructions, not as a picture.

The fertilizer is a question of dates. January 2026 is both the training data cutoff of Claude Sonnet 5 and its reliable knowledge cutoff, meaning the date through which its knowledge is most extensive and reliable. An April 2026 product falls after that, so the app should include the product details in the request.